**We prototyped by executing Claude's code right inside our app. Now we're moving to our own sandboxed container, and my lead says we'll have to redesign how tools are presented to Claude. True?**

Not true. Your prototype is client-side direct execution and your target is self-managed sandboxed execution, two self-hosted forms of the programmatic tool calling pattern. From Claude's perspective the approach is the same in both: it receives a code execution tool and a description of the available functions, and it calls the tool with code.

The difference is where that code runs. In the first, your application runs it locally with no sandbox. In the second, it runs in a sandboxed container with security restrictions, for example no network egress. Tools that require external resources will then need a protocol for running outside the sandbox.